The beta header value `user-profiles-billing-2026-10-01` belongs to Linked billing, which is in beta on the Claude API and lets customers pay for a product's Claude usage through their own Claude organization. Its scope is narrow. A request needs this header only if its body includes `billing_policy`, the field that selects the payer. A request that omits `billing_policy` is paid for by the developer and goes out without needing the Linked billing beta header.